**`zoom_video_sdk_api.h`, `zoom_video_sdk_interface.h` and `zoom_video_sdk_delegate_interface.h`**

`zoom_video_sdk_api.h` is the Zoom Video SDK for Linux header that provides `CreateZoomVideoSDKObj` and `DestroyZoomVideoSDKObj`. `zoom_video_sdk_interface.h` provides `IZoomVideoSDK`, the main singleton object for session creation, callbacks and features. `zoom_video_sdk_delegate_interface.h` provides `IZoomVideoSDKDelegate`, which holds the event callbacks for session events. The Zoom plugin's Linux API reference in Anthropic's knowledge-work-plugins repository counts all three among the essential headers.

```cpp
#include "zoom_video_sdk_api.h"              // CreateZoomVideoSDKObj, DestroyZoomVideoSDKObj
#include "zoom_video_sdk_interface.h"        // IZoomVideoSDK
#include "zoom_video_sdk_delegate_interface.h" // IZoomVideoSDKDelegate
```